**I got one over-budget notification from a Claude Managed Agents session, raised the cap from $5 to $10, and work continued. Is that notification used up for the session?**

The limit is per budget value, not per session. `session.budget_reached` fires when a session reaches its budget and pauses, and it fires at most once for each budget value. The $5 budget (amounts are in cents, so `"500"`) has had its event. The $10 budget is a different value and can have its own event if the session reaches it.

Two delivery rules still apply. Your endpoint has to be subscribed to `session.budget_reached` at the moment the event is emitted, and the same event can be delivered more than once, so dedupe on the top-level event `id`.